# Reference card: Claude Code environment variables from April 7 to 9, 2026

Five environment variables appeared in Claude Code's releases over these three days. Four are set by the user. The fifth is passed by Claude Code to its child processes.

| Variable | Who sets it | Version | Effect |
|---|---|---|---|
| `CLAUDE_CODE_USE_MANTLE` | User | 2.1.94 (April 7, 2026) | A value of `1` enabled Amazon Bedrock powered by Mantle |
| `CLAUDE_CODE_PERFORCE_MODE` | User | 2.1.98 (April 9, 2026) | Edit, Write and NotebookEdit failed on read-only files, with a `p4 edit` hint |
| `CLAUDE_CODE_SUBPROCESS_ENV_SCRUB` | User | New effect in 2.1.98 | Activated subprocess sandboxing with PID namespace isolation on Linux |
| `CLAUDE_CODE_SCRIPT_CAPS` | User | 2.1.98 | Limited script invocations per session |
| `TRACEPARENT` | Claude Code | 2.1.97 (April 8, 2026) and 2.1.98 | Reached Bash tool subprocesses when OTEL tracing was enabled |

**Mantle.** The variable takes an explicit value:

```bash
CLAUDE_CODE_USE_MANTLE=1 claude
```

**Perforce.** The mode exists to stop read-only files from being overwritten silently. It names three tools, Edit, Write and NotebookEdit, and its hint points to `p4 edit`.

**Sandboxing.** The PID namespace isolation carried two conditions: the platform had to be Linux, and `CLAUDE_CODE_SUBPROCESS_ENV_SCRUB` had to be set.

**Tracing.** `TRACEPARENT` follows the W3C format. A program started through the Bash tool inherits it when OpenTelemetry (OTEL) tracing is on, and the purpose is for that program's spans to attach as children in Claude Code's trace tree.